**Q: I'm the only lawyer at my company and cover contracts, deals, HR and privacy. Which Claude for Legal plugins match those?**

Four plugins in Anthropic's Claude for Legal repository line up with your work. `commercial-legal` is for in-house commercial matters: vendor, NDA and SaaS review, renewals and escalations. `corporate-legal` covers M&A diligence, closing checklists, board consents and entity compliance. For HR questions, `employment-legal` handles hire and termination review, worker classification, leave and investigations. `privacy-legal` covers DPAs (data processing agreements), DSARs (data subject access requests), PIAs (privacy impact assessments), privacy triage and policy monitoring. Their outputs are drafts for attorney review, and you remain responsible for the legal positions in your work product.